# Analyst's note: why token totals built from Claude API spans can be off

The Claude API can export an OpenTelemetry span for each model request to a *destination*, an OTLP endpoint that you configure. A report that adds up token usage from those spans can come out too high or too low, for four separate reasons.

**Too high: repeated spans.** Delivery is at-least-once, which means that one span may be stored twice. Group by trace ID and span ID, keep one row from each group, and only then sum.

**Too low: lost spans.** Export is best effort. A span can disappear before delivery, and the API can't send it again. No query recovers it, so label the total as approximate.

**Too low for one period: a disabled destination.** A stretch with no data may match a time when the destination was disabled. The API drops spans for a destination in that state. Clicking **Enable** in the Claude Console restarts export within about a minute, but the dropped spans are never delivered afterward. Mark such periods as missing rather than as zero usage.

**Wrong for compactions: a query from the beta.** A query written during the OpenTelemetry beta may read a compaction's model or token usage from `anthropic.compaction` spans. Migrate it so that it reads the `anthropic.model_request` spans nested under each compaction span.

Only the first and last causes can be corrected in the query itself.